**Q: New to MCP clients here. Do I need to escape a resource URL or a tool name with dashes before I copy it into a header?**

For these cases you send the value unchanged. MCP SEP-2243 (created 2026-02-04) has Streamable HTTP clients copy the tool name or resource URI from the request body into the standard `Mcp-Name` header. Its conformance tests list four values that the client sends as-is and the server accepts:

```
Mcp-Name: my-tool-name
Mcp-Name: my_tool_name
Mcp-Name: file:///path/to/file%20name.txt
Mcp-Name: https://example.com/resource?id=123
```

Hyphens and underscores in tool names pass straight through, and so do the `%20` in the file URI and the query string in the HTTPS URI. Because SEP-2243 is preserved as accepted, consult the current MCP specification for later changes.